Writing a Model Context Protocol (MCP) client for an internal data tool, Priya copied an older example that opens with a greeting exchange before any real work. She wants her client to follow specification revision 2026-07-28 and is unsure whether that opening step still belongs.

It does not. Revision 2026-07-28 made MCP stateless by removing the `initialize`/`notifications/initialized` handshake (SEP-2575). The information that the handshake carried now travels with every request, inside its `_meta` field. The protocol version goes under the key `io.modelcontextprotocol/protocolVersion`, and the client's capabilities go under `io.modelcontextprotocol/clientCapabilities`. Priya deletes the handshake code and adds both keys to each request her client sends. She also handles `UnsupportedProtocolVersionError`, which is the error returned when the protocol versions do not match.